**Briefing: the Klaviyo Skills – Automations.app plugin for Claude**

Klaviyo Skills – Automations.app is a plugin listed in the Claude plugin marketplace at claude.com/marketplace/plugins, where it can be added to Claude. Its listing says that it contains 12 Klaviyo skills, each a named unit aimed at one kind of Klaviyo work. The subjects that the listing gives for the set are ecommerce flows, audiences, consent, email and SMS, signup forms, campaign testing, reporting, deliverability, and read-only API planning.

Three of the skills, as the listing describes them, show how far apart the jobs can be.

- **Reviewing an account.** The `klaviyo-account-audit` skill audits a Klaviyo account. It works from sanitized settings and aggregate reports, and it prioritizes fixes in four areas: flows, consent, deliverability, and reporting.
- **Running an experiment.** The `klaviyo-ab-testing` skill designs Klaviyo tests and also interprets them. A test can concern a campaign, a flow, or a form, and it comes with a clear hypothesis and a decision rule.
- **Planning data access.** The `klaviyo-api-readonly` skill designs or reviews access to Klaviyo data that is both authorized and read-only. It uses current API revisions, minimal scopes, cursor pagination and rate limits.

These three correspond to parts of the plugin's summary. Campaign testing is the territory of `klaviyo-ab-testing`, and read-only API planning belongs to `klaviyo-api-readonly`. The audit skill spans several of the listed subjects at once, since flows, consent, deliverability, and reporting all appear both in the plugin's summary and among the fixes that the audit prioritizes.